Reading very long build logs, a release engineer once set his wheel multiplier for Claude Code to 15 through his shell. Today he opens the interactive speed adjuster out of curiosity, sees 10, and hesitates over the Enter key.

The hesitation is justified. In Claude Code's fullscreen rendering, a research preview, the `/scroll-speed` command writes the same value that the `CLAUDE_CODE_SCROLL_SPEED` environment variable sets, and it persists that value to `~/.claude/settings.json`. The two routes have different ceilings, though. The variable accepts positive values up to 20, while the dialog's maximum is 10.

```bash
export CLAUDE_CODE_SCROLL_SPEED=15
```

With a value above 10 like this one, the dialog displays 10, and saving from the dialog persists 10. For speeds between 10 and 20 he uses the environment variable and avoids saving from the dialog. Neither route applies in the JetBrains IDE terminal.